Dmitri maintains a React Native app that sales representatives use for video calls with distributors. He is adding a sign-out button and wonders whether the meeting library needs to be told when someone leaves the app for good or logs out.

The app relies on the Zoom Meeting SDK, and the Zoom plugin for Claude covers this moment. That partner-built plugin, kept in the anthropics/knowledge-work-plugins repository, ends its recommended runtime flow with a sixth step: call `cleanup()` on app shutdown or logout. It closes a sequence that opened with wrapping the tree in `ZoomSDKProvider` and running `initSDK` once, and it follows the step in which the native Meeting SDK UI and session run.

Dmitri therefore calls `cleanup()` in his new logout handler and also in the code that handles app shutdown.